For an antiques-auction research agent, the product owner has written three numbers on a sticky note: begin discarding old lookup results at 30,000 input tokens, hold on to three tool uses, and remove no less than 5,000 tokens. The C# developer needs to know where each number belongs.

Context editing, a beta feature of the Claude API, has an edit for clearing tool uses, `BetaClearToolUses20250919Edit`. In the C# SDK its three settings each take a dedicated type. `Trigger` is given a `BetaInputTokensTrigger`, `Keep` a `BetaToolUsesKeep`, and `ClearAtLeast` a `BetaInputTokensClearAtLeast`:

```csharp
Betas = ["context-management-2025-06-27"],
ContextManagement = new BetaContextManagementConfig
{
    Edits = [new BetaClearToolUses20250919Edit
    {
        Trigger = new BetaInputTokensTrigger(30000),
        Keep = new BetaToolUsesKeep(3),
        ClearAtLeast = new BetaInputTokensClearAtLeast(5000)
    }]
},
```

None of the three is required, so any or all of them may be left out. These lines sit in a request sent through `client.Beta.Messages.*`.